Admin API keys for the project tag endpoints (beta) apply per organization when organizations are linked. Each Claude organization that is linked under a parent organization needs an Admin API key of its own. The key to use for a request about a claude.ai project's tags therefore depends on which linked organization the project is in.